**No Safety Cases API access? Check your second storage setting**

An organization on Claude Platform without access to the Safety Cases API gets no Safety Cases to its team unless a bucket is selected for them. Choosing a customer-owned bucket under **Sealed Safety Data storage** doesn't cover this, because Enterprise Frontier Safeguards (EFS, in beta) has a second setting in the Claude Console. On Claude Platform it is optional and accepts a bucket that can receive Transcripts and Safety Cases. On Claude Platform on AWS, the bucket is selected there as well. That second setting is **Safety Case and Transcript storage**.